Developers who wanted their own tools and data sources connected to their coding environment, but did not want to manage local servers, gained that option on June 18, 2025. On that date Anthropic announced that Claude Code supports remote MCP servers, which are vendor-maintained servers that expose tools and resources from outside services. The stated purpose was to let people personalize their coding experience. Anthropic said the support was already available in Claude Code when the news was published.